**Decision guide: does Windows-MCP fit the job?**

Windows-MCP is an open-source MCP server, a piece of software that bridges large language models (LLMs) and the Windows OS. The questions below match common needs against the claims in its Claude marketplace listing.

**Is the task one that an agent performs on Windows?** File navigation, application control, interaction with the user interface and quality assurance (QA) testing are the examples that the listing gives of what AI agents can do through the server.

**Must the model have vision or special training?** According to the listing, it need not. Vision is optional and any LLM works, because Windows-MCP depends on neither traditional computer vision techniques nor fine-tuned models. The stated benefit is less complexity and a shorter setup time.

**How quickly must one action follow another?** The listing puts typical latency between actions at 0.2 to 0.9 seconds. That range depends on system load, on the applications that are active and on the inference speed of the LLM, so a workflow with tight timing should be judged with all three in mind.

**Will the built-in tools need changing?** The project is presented as customizable and extendable. Its listing says that tools can be easily adapted or extended for custom automation workflows or AI integrations.

**Is access to the code required?** The complete source code is published under the MIT license, and the listing describes Windows-MCP as lightweight, with minimal dependencies.